A tool error removes images without exception in the MCP connector (beta, header `mcp-client-2026-11-21`) of the Claude Messages API: when a Model Context Protocol (MCP) tool reports an error, its images are always left out. Properties of the images can lead to omission as well. The API may drop ones that are animated, very small, too large, too many, or in a format other than JPEG, PNG, GIF or WebP. A `text` block replaces what was omitted.